**Monthly spend limit** is the Claude Console setting that caps how much a workspace spends in a month. Open Spend limits at `platform.claude.com/spending/spend-limits`, pick the workspace from the dropdown under **Workspace limits**, and click **Set limit** or **Adjust limit** beside the setting. Spend limits are not available for the default workspace on Claude Models on Google Cloud (Anthropic managed) or on Claude Platform on AWS.